**curl command to list my org's telemetry destinations on api.anthropic.com?**

Put your key in the `ANTHROPIC_API_KEY` environment variable and run this:

```bash
curl https://api.anthropic.com/v1/organizations/telemetry_destinations \
    -H 'anthropic-version: 2026-10-21' \
    -H "Authorization: Bearer $ANTHROPIC_API_KEY"
```

It calls the Claude API's beta List Telemetry Destinations endpoint with a GET request, passing the key as a bearer token. With no query parameters, you receive the first page: up to 20 destinations in `data`, newest first, plus a `next_page` cursor that is null on the last page. This form is for the Claude API at `api.anthropic.com`. Claude Platform on AWS and Google Cloud (Anthropic managed) use different URLs and credentials.